**Q: We restored an older database backup, and now some Sign in with Claude refreshes fail with `invalid_grant`. Can the error tell me which users really unlinked and which just have stale tokens?**

The code alone can't separate them. In Sign in with Claude (beta), a refresh token that has expired, or one that has been replaced, fails with the same `invalid_grant` as a token whose connection was unlinked. Your backup may hold replaced tokens: a later sign-in with offline access (the approval that lets your app keep its access) ends the earlier ones. Handle every affected user alike by treating them as signed out and sending them to sign in again with offline access. If your app keeps tokens on each device, let the user start that sign-in, since it ends their tokens on other devices.